A mining group has a workspace per site, all in one Slack Enterprise Grid, and its Slack defaults leave Claude off. The north site turned Claude on for a shared equipment channel and chose a model. A developer at the south site asks what reaches her side.

Only the on switch can. In the Claude Tag API (beta, Claude Enterprise organizations only), a `true` for `enabled` (`Enabled` in C# and Go), stored for the same channel under another Grid workspace, overrides the organization's Slack defaults. This holds only if neither the channel nor its own workspace sets `enabled`. The model and the other settings aren't inherited this way.

Her read with `include_inherited=true` returns that `true`, but it can't confirm how Claude acts. In channels shared across workspaces, Claude might follow the Slack defaults alone, and no response shows when that happens.